Marcus helps administer his company's Claude Enterprise organization and was asked to give the platform team access to a program that Anthropic recently approved. He opens the role editor, goes to the Models tab and scrolls down to Grants, but every checkbox is grey. Hovering over one shows the message "Only organization owners can change which grants this role has."

The grey boxes reflect a permission rule. A grant is a program that Anthropic issues to an organization after approving its application, and in Claude Enterprise only an Owner or Primary Owner can assign grants to custom roles. Marcus holds neither position, so he can't check or clear those boxes himself. His next step is to ask an Owner or Primary Owner to edit the role, check the box for the grant in the Grants section, and select "Save."